**Several releases behind on self-hosted Claude Managed Agents**

An operator who has skipped several releases of self-hosted Claude Managed Agents doesn't have to step through them one at a time. From 0.17.0, 0.18.0, or any other earlier version, the deployment can move straight to 0.20.0. If you've lost track of your starting point, check the file name of the archive used for the installation, because the installed release number appears there.